**Avoiding duplicate tool runs with async tools**

Running a deploy twice is the risk for a client that starts a tool on its call event and starts it again when the same ID shows up later. With async tools in Claude Managed Agents (beta), the agent can work during open calls, but the session still goes idle if nothing else is running while the tool works. The client should run every call a single time and skip idle notices for calls already underway. Those notices are `session.status_idle` events with `requires_action`, which name the calls in `event_ids`.